**Q: Do Claude Whiteboards, Claude Sheets, and Claude Data work on my phone too? Anything to set up first?**

They do work on mobile. According to Anthropic's November 10, 2026 announcement, Claude Whiteboards (shared brainstorming boards), Claude Sheets (spreadsheets Claude builds and edits with you), and Claude Data (formerly Claude Dashboards) all work on web, desktop, and mobile. The requirement Anthropic lists for getting started applies to Claude Data: it needs a data connector, such as a warehouse or a CRM. All three products are available on all paid plans.